How does an agent get back to work after an automatic pause in self-hosted Claude Managed Agents? The pause came from risk detection, which reviews agent sessions, and lifting it is a task for an administrator. Expect the sandboxes ended by the pause to stay ended, and be aware that the following check may pause the agent once more. The administrator opens that agent's page and clicks **Resume**.